**The three Claude Tag stop steps that delete nothing**

Asking Claude Tag to stay quiet, removing it from a Slack channel, and turning off a scope's switch (for a channel, workspace or the organization) do not delete any data. After removal from a channel, Claude stops responding there, while the channel's memory and routines stay on record, and re-adding Claude restores them. One exception applies to sessions: if the organization has a retention period for sessions, a channel's sessions can still be deleted once they've been inactive for longer than that period.